Three likely misconceptions, each particular to the text and task at hand, are written into an ELA plan under the labels *What students do*, *Why it happens* and *Teacher move*. They come either from the Learning Commons Knowledge Graph or from training knowledge. Two or three Tier 2 target words, given with definitions and text context, share the same part of the plan. In Anthropic's `k12-lesson-plan-creation` skill, that part is titled "Vocabulary & anticipated challenges."